**Clean slate before a setup retry: what must survive? Claude Enterprise MCP tunnel, with one Argo CD cluster and one Docker Compose install.**

Two things have to stay in place. On Argo CD, as on Helm, keep the `mcp-tunnel` Secret. On Docker Compose, keep the `data/` directory. Either one can hold a certificate authority (CA) that is already on the tunnel, and setup keeps a CA that it finds there when you run it again.

If your cluster install has another install name, read that name in place of `mcp-tunnel`. The warning holds whether you rerun setup with the existing token or with a new setup token. On a research preview tunnel, the rerun instructions apply only on release 3.0.0 or later.